For people who manage software with a package manager, Anthropic's terminal coding agent is available through both WinGet and Homebrew. On Windows, the WinGet command is:

```powershell
winget install Anthropic.ClaudeCode
```

On macOS or Linux, the Homebrew command uses the `--cask` flag:

```bash
brew install --cask claude-code
```

Each of these installs Claude Code, the agentic coding tool that works through natural language commands.